`organization_id` is an optional query parameter of Get Plugin Version, the Plugins API endpoint that returns one version of a Plugin for Claude Enterprise organizations. It names a child organization to read instead of the organization the key was created in. That redirection works for a `read:org_audit` or `read:compliance_org_data` key that was created for all of a parent organization's linked organizations, and the target must be a child of that parent. The value is the organization's UUID or its `org_`-prefixed ID.